# Annotated commands: new setup-created CA for an MCP tunnel on Helm

These three commands are the core of replacing a certificate authority (CA) that the setup component created for a Claude Enterprise MCP tunnel. They assume `values.yaml` and an install called `mcp-tunnel`; substitute your install's name if it differs. Have OpenSSL 3, the old CA's fingerprint, room under the two-CA limit, and the chart version and digest (recorded or recovered) ready.

In the values, confirm that `tunnel.domain` is set, that `setup.skip` isn't `true`, and that `certificates` contains `setupTokenSecret` alone, naming `tunnel-setup`.

**Store the setup token.** An Owner creates the token. `read -rs` takes it silently, and it reaches `kubectl` through a pipe.

```bash
kubectl -n mcp-tunnel delete secret tunnel-setup --ignore-not-found
(
  printf 'Setup token: '; read -rs TOKEN; echo
  [ -n "$TOKEN" ] && printf %s "$TOKEN" |
    kubectl -n mcp-tunnel create secret generic tunnel-setup \
      --from-file=setup-token=/dev/stdin
)
```

Expect `secret/tunnel-setup created`.

**Clear the stored CA.** Four keys become null. There is no way back, and server certificate renewal is impossible until setup passes.

```bash
kubectl -n mcp-tunnel patch secret mcp-tunnel \
  -p '{"data":{"ca.crt":null,"ca.key":null,"ca-pending.crt":null,"ca-pending.key":null}}'
```

**Run setup immediately.** The upgrade uses the recorded version and digest with no further edit. The chained commands wait on the rollout and list the gateway pods. Argo CD users start a manual sync in its place.

```bash
helm upgrade mcp-tunnel \
  oci://us-docker.pkg.dev/anthropic-public-registry/charts/tunnel:<chart-version>@<chart-digest> \
  -n mcp-tunnel \
  -f values.yaml &&
  kubectl -n mcp-tunnel rollout status deployment/mcp-tunnel &&
  kubectl -n mcp-tunnel get pods -l app.kubernetes.io/component=gateway
```

If setup fails, correct the error and repeat it before serving the new certificate.